An architecture firm hosts its project-files assistant's Claude Enterprise MCP tunnel on two Docker Compose hosts, with a server certificate it supplied. The developer has copied in files signed by a new certificate authority (CA). His only evidence that they took effect is that the files are on disk.

The replacement continues only when every host satisfies one of two conditions. The first is a reload message in the proxy's logs. From the install's deployment directory, run:

```bash
docker compose logs --since 1h mcp-proxy
```

The output must contain `TLS certificate reloaded`, with a time later than when the new files were copied. An earlier entry doesn't count.

The second condition is that the host's containers were created again after the copy. Either one is enough for a given host. Once both hosts qualify, he tests the tunnel with a tool call.